Before bidding on a company, an acquirer's team may need to check outstanding litigation, IP ownership structure, whether customer contracts are transferable, and whether key contracts contain change-of-control provisions. It may also need the regulatory approval timeline and jurisdictions, plus a view of key-person retention risk, especially for founders and CTOs. The S&P Global plugin's tear-sheet skill offers these six items as good examples of concrete, actionable diligence, which is what its Corporate Development (Corp Dev) template wants under the open questions bullet of Integration Considerations.